When clients of the marketing agency Power Digital connect their data, it goes through a Snowflake-based platform that the agency builds itself. Reporting, in-house tools and models that improve marketing performance are all powered by it, and it serves both the agency's teams and its clients. Power Digital calls this platform Nova, according to an Anthropic article dated September 23, 2026.